Secrets don't belong in the system prompt, tool definitions, tool results, or other text that a platform adds to a customer's Claude requests when that customer holds the bucket. A customer who both sends requests and holds the bucket might infer the added text, even if no Safety Case (a record their team reviews) exists. This warning applies to a customer's own bucket in Enterprise Frontier Safeguards (EFS).